When an admin claims promotional credits for Claude Code Review, or otherwise enrolls the organization in a Code Review promotion, the Claude Compliance API logs the enrollment. The entry always identifies the promotion through `promo_id`, and it may include a date-time in `expires_at` showing when the promotional access or credits run out. Among the activities listed by `GET /v1/compliance/activities`, this event has the type `claude_code_review_promo_enrolled`.